A developer working through AWS who does not want to lag behind the first-party Claude API needs a service whose API surface matches it on the same day. That holds, with some per-feature exceptions, when Anthropic is the operator of the AWS-based service. The offering that meets this description is Claude Platform on AWS; on the partner-operated Amazon Bedrock, release schedules vary.